A cloud architect reading riv2025-long-horizon-coding-agent-demo, Anthropic's archived re:Invent 2025 repository, wants to separate the environment that hosts the agent from an individual run, and to learn how long one run may last.

The lasting part is the AgentCore Runtime, the AWS-managed container environment that holds the Docker image and environment variables. A runtime ID identifies it, set as `AGENT_RUNTIME_ID` in `Makefile.local`. The repository's onboarding guide suggests thinking of it as a managed EC2 that AWS provisions per request.

A session is a separate invocation of that runtime and a single agent run. It builds one issue, carries a 33-character session ID and lives for up to 8 hours. It is tracked in AWS SSM Parameter Store at `/claude-code/session-id`.